A university IT administrator maintains an office-hours portal with Zoom meetings embedded in it. The portal runs on a release two major versions old, and he asks whether it still gets fixes.

According to the SDK Upgrade Guide in the partner-built Zoom plugin from Anthropic's knowledge-work-plugins GitHub repository, it does not. The guide describes Zoom's SDK version support policy in three tiers. The latest version gets full support. The previous major version gets security fixes only. Older versions get no support, and upgrading is recommended for them.

His portal falls in the third tier. Moving up one major version would bring security fixes but nothing more, and only the latest version carries full support. For customer upgrades from older versions to the latest, the guide points to `sdk-upgrade-workflow.md`, a version-by-version migration workflow.